**`client.messages.countTokens` (Anthropic TypeScript SDK)**

`countTokens` is the token-counting method on the `client.messages` namespace of the Anthropic TypeScript SDK. It accepts a single object of parameters, issues a POST request to /v1/messages/count_tokens, and returns a `MessageTokensCount`. The method name is camelCase (`countTokens`), while the URL path spells the same words with an underscore (`count_tokens`).

```ts
client.messages.countTokens({ ...params }) // -> MessageTokensCount
```